For Claude to click links, type text, move between pages, or fill out forms on a website, it needs a way to see the current page and act inside it. Anthropic provides this through a browser extension that works with the user's existing logins. The extension is called Claude in Chrome.